The only marketer at a young software company manages to get a single article onto the company site every few weeks, and he wants to know what pace others have reached with AI help. Chris Lu, co-founder of Copy.ai, gave a concrete comparison in Anthropic's case study on the company, a go-to-market AI platform that uses Claude for content generation. "We're seeing customers go from publishing one blog post a month to a blog post a day," Lu said. He called that "a massive difference in terms of content output and potential marketing impact." The change from monthly to daily posting is what Lu said Copy.ai was observing among customers at the time, and he described the marketing impact as potential.